**Q: Since Nimbus Land appears in the Claude marketplace, does that mean Anthropic has verified that its tools work properly?**

No. The Claude marketplace listing for the Nimbus Land plugin, which deploys and runs apps on hosting in Canada, carries this warning: "Only use plugins from developers you trust." It gives the reason too. Anthropic does not control which tools developers make available, and it cannot verify that those tools will work as intended. Anthropic also cannot verify that the tools won't change. Before connecting Nimbus Land to Claude, the question to settle is whether you trust its developer.